To deal with an inbox that kept him working late, Anthropic account executive Jared Sires wanted replies to customer emails drafted for him. He had never coded, so he turned to Claude Code and built an application that runs inside Gmail and calls the Claude API. Its responses sit in the drafts folder until he reviews them. He named the application Claude Drafts, shortened to CLAFTS, as Anthropic reported on June 5, 2026.